# How to Handle Guidance, Estimates and the Price Target

These steps follow best-practices.md, the reference guide of the earnings-analysis skill in the earnings-reviewer plugin of Anthropic's anthropics/financial-services repository. They cover the forward-looking part of a quarterly earnings update.

1. **Fix the baseline.** The beat/miss analysis compares reported results with consensus, meaning market expectations. Cite a consensus provider such as Bloomberg or FactSet, with an "as of" date at the pre-earnings close. Cite the company's reported figures to the earnings release or the 10-Q filing.

2. **Analyze guidance.** If the company provided guidance, analyze and quantify the changes. Cite current guidance to the earnings call transcript or release, cite prior guidance to the previous quarter's materials, and hyperlink both. If the company gave no guidance, say so explicitly.

3. **Update the estimates.** Forward estimates are required for both the current year and next year. Show old vs. new clearly and explain what changed and why.

4. **Build the estimates table.** It presents old and new figures with a change column. It is one of the 1-3 summary tables the report allows, which are not comprehensive tables. Each one needs clear column headers, a shaded header row and a source line at the bottom.

5. **Revisit the price target.** An estimate change above 5% usually means the price target changes too. If the target stays where it was, state that it is maintained, and explain the valuation methodology.

6. **State the rating.** Confirm or change it with a clear rationale, and tie the quarter's results back to the investment thesis.